A tabletop game master agent remembers campaign events across play sessions. Its developer wrote a cleanup script that deletes outdated notes through the Claude API, and it fails with a 403.

The script runs in a `limited` cloud sandbox on Claude Managed Agents (beta, header `managed-agents-2026-04-01`), where memory store, memory and memory version requests can fail with two different 403 messages. If another organization owns the key, the message starts with `This credential's organization is not allowed from this sandbox or network.` Other such requests that make a change get a message starting with `Requests sent from a sandbox with restricted network access are not allowed to create, change or delete memory stores or memories.`

The opening words tell the developer which case applies. Either way, the script's calls should move out of the sandbox. Editing `allowed_hosts` does not fix these errors, and `unrestricted` networking is not the remedy.